A freelance web developer has just added Ory's plugin to Claude Code and wants to know what she can type directly, apart from the skills and hooks it brings. The plugin is the Ory Agent Plugin, which offers scaffolding skills, a local Ory instance, and authentication, authorization and audit for every tool call. Its marketplace listing shows three slash commands, which are commands entered with a leading slash:

```
/local-up
/local-down
/temporal-up
```

These three are listed as their own group among the plugin's contents, next to the Ory Claude MCP server, six skills such as `ory-local-dev` and `ory-auth-setup`, and six hooks. The exact spellings use hyphens: `/local-up`, `/local-down` and `/temporal-up`.